**If my application aliases `httpx` for `anthropic` Python SDK 1.x, do I get a compatibility wrapper that imitates `httpx`, or lookalike classes of some kind?**

Neither. Once `httpx2.alias_httpx()` has run at the top of the application's entry point, a later `import httpx` returns the `httpx2` module itself. `httpx2` is the maintained fork of `httpx` that SDK 1.x uses for HTTP.

```python
import httpx2

httpx2.alias_httpx()

import httpx

assert httpx.Client is httpx2.Client
```

The assertion holds because both names refer to one class. Application code written against `httpx` therefore builds the same classes the SDK works with. This depends on ordering: the alias call must come before any import of `httpx` or `httpcore`, or it raises `RuntimeError`. It also belongs in applications only, never on a library's import path.